**The loop that says yes to everything**

Runs of a wedding-planning app's vendor assistant occasionally stopped and waited, so a developer patched the Python event handler to approve whatever was pending. That patch needs to come out.

The waiting comes from the `auto` permission policy in Claude Managed Agents, set on the agent's built-in toolset:

```python
{
    "type": "agent_toolset_20260401",
    "default_config": {"enabled": True, "permission_policy": {"type": "auto"}},
}
```

With `auto`, a tool call can pause for approval, and the application's loop over the session's event stream supplies the answer. Two rules govern that answer. Code should never reply `allow` to every paused call. When nobody is watching the run, the reply should be `deny`.

For the app, a planner sitting at the dashboard can be shown the paused call and asked to decide, while background runs with no planner present deny it.